A workforce planner at a travel agency relies on older-style reports about her phone staff, including time sheets and per-queue figures. The developer automating her weekly export asks how many permissions those calls involve.

According to the Zoom plugin's granular OAuth scopes reference, four endpoints in the Zoom Contact Center group Reports (Legacy Reports) share one scope, which is the permission an app requests:

```
contact_center:read:agent_report:admin
```

The four are List historical queue's agents reports, List agent leg reports, List agent's time sheet reports, and List historical agent reports by queue. An export limited to those calls needs only that scope from the group. One agent-related endpoint falls outside the set: List agent's status history reports has its own scope, `contact_center:read:agent_status_report:admin`. The Zoom plugin is a partner-built plugin for Claude.